**Field names for a Claude tool definition?**

*Writing raw JSON for the Messages API. I guessed `parameters` for the arguments. Right key?*

The key is `input_schema`. An entry in the `tools` array of a Claude Messages API request is defined with `name`, `description` and `input_schema`. Here is a tool that takes one required string argument:

```json
{
  "name": "get_weather",
  "description": "Get the weather forecast for a city.",
  "input_schema": {
    "type": "object",
    "properties": { "city": { "type": "string" } },
    "required": ["city"]
  }
}
```

`name` identifies the tool and reappears in Claude's `tool_use` block when the tool is called. `description` says what the tool does. `input_schema` describes the arguments: an object whose `properties` include `city`, with `city` listed under `required`.